**Q: Which packages and versions does the mcp-builder Node template depend on?**

In the package.json template of the Node/TypeScript MCP guide in Anthropic's mcp-builder skill (anthropics/skills), there are three runtime dependencies and three development dependencies. At runtime it uses the MCP SDK at ^1.6.1, `axios` at ^1.7.9 for HTTP requests, and `zod` at ^3.23.8 for validation. For development it lists `@types/node`, `tsx` and `typescript`.

```json
"dependencies": {
  "@modelcontextprotocol/sdk": "^1.6.1",
  "axios": "^1.7.9",
  "zod": "^3.23.8"
},
"devDependencies": {
  "@types/node": "^22.10.0",
  "tsx": "^4.19.2",
  "typescript": "^5.7.2"
}
```

These versions go with the guide for v1 of `@modelcontextprotocol/sdk`. That guide is for projects that already depend on v1, and it points new servers to the v2 guide.